To check which roles connect to a Claude connector through managed authorization, an admin reads the Applied roles list; to check what has been granted, the admin reads Scopes. Both entries reflect the connector's current state under Enterprise-managed auth (Team and Enterprise plans), and both appear after Managed authorization setup is complete, on the connector's Configuration tab.